**Listing models at startup and batching work overnight**

A service might look up the available Claude models when it starts and then process a large job as a batch. That design rules out Microsoft Foundry, Amazon Bedrock and Google Cloud Vertex AI, since those three support neither step. It fits Claude Platform on AWS and the first-party Claude API, where both steps use generally available endpoints: the Models API for the listing and Message Batches for the job. The data residency parameter `inference_geo` follows the same split.